Marek co-founded a small startup, and an investor holds exactly half of its outstanding shares. Before the startup contributes code to Anthropic's claude-tag-plugins project, he wants to know whether that investor gets grouped with his company under the paperwork.

It depends on "control", a term defined in the project's Individual Contributor License Agreement (CLA) v2.2. The agreement treats a contributing entity and the entities linked to it by control as a single Contributor. Control means any one of three things:

1. The power, direct or indirect, to cause the direction or management of the entity, whether by contract or otherwise.
2. Ownership of fifty percent (50%) or more of the outstanding shares.
3. Beneficial ownership of the entity.

Half of the shares meets the second test, because the threshold is 50% or more. An investor entity holding that stake has control under this definition.